**Design note: two kinds of pull requests, two scores**

The `/eval-builder` command in Claude Code (public beta) measures `/code-review` with a test set, a list of past pull requests. The set has two groups, and each one feeds a different score.

*Bug-introducing pull requests* added a bug that was fixed later. They produce **Recall**, the number of known bugs the review caught, shown as a line such as "3 of 4 findings caught". The unit is the bug rather than the pull request: each bug is one finding, and one pull request may contribute more than one. A passing mention is not enough. More than half of the pull request's reviews must give the bug a severity of important.

*Healthy pull requests* have no known bug. They produce **Noise**, the average number of comments in a review of such a pull request, for example "4.1 comments per review of a healthy PR, 0.3 of them important". Nits are counted, as are pre-existing bugs that a review can hide. Comments you label as real bugs are left out.

Claude gathers both groups. You name the place where incidents are recorded, or let it use Git history alone, and it finds up to three bug-introducing pull requests along with similar healthy ones.

The set anchors the loop that the first run follows. Claude finds and saves the pull requests, `/code-review` reviews each as it was at merge time, and you write a `REVIEW.md` rule for what was missed. Running the test again shows whether the rule helped.